Marisol maintains a booking website for a small chain of climbing gyms. After Claude Code reworked a pricing file in a way she didn't like, she tried to roll the code back to an earlier point in the conversation and got this:

```text
Failed to restore the code:
No files were restored: 1 file failed (backup missing, or the file could not be updated)
```

The message comes from `/rewind`, the Claude Code command that restores code to an earlier checkpoint. It appears when the restore fails on at least one file and restores no files at all, so Marisol's pricing file is still in its edited state. The parenthetical gives the two possible causes: the backup is missing, or the file couldn't be updated. This is an error, unlike `Restored the code, but skipped N files`, which is a warning that only some paths were skipped.